Diego leads the team behind a live auction app whose sales happen in Zoom meetings. The app's screen must change as soon as a meeting starts, and he asks when an always-open connection is worth choosing.

The `setup-zoom-websockets` skill in the partner-built Zoom plugin for Claude, in Anthropic's knowledge-work-plugins repository, lists four cases for choosing WebSockets, a persistent connection to Zoom, over webhooks, which are one-time HTTP POSTs. It recommends WebSockets when real-time, low-latency updates are critical, when security is paramount (its examples are banking, healthcare and finance), when you don't want to expose a public endpoint, or when you need bidirectional communication. The skill's comparison supports these cases: WebSockets have no HTTP overhead, connect directly with no exposed endpoint, and work in both directions. Diego's app matches the first case, critical low-latency updates.